# Block or degrade: a decision guide for `quote-build`

The geometry estimate contract in the claude-for-manufacturing plugin (Anthropic's claude-plugins-official repository) tells the `quote-build` skill how to react when an estimate of a part's geometry is absent or flawed. To block is to stop the affected work. To degrade is to continue and state the limitation. Gate 3 is where the estimator rules on the estimate, and the internal sheet is the plant-side document.

1. **Is there an estimate for the line?** If there is none, and no current-revision routing either, degrade. After Gate 3 in Chain 1 (RFQ to quote), the ladder of hour sources starts at closed-job actuals where they exist, and falls to first principles (rung 4), labelled, where they do not. The internal sheet explains that the design step did not run and why.

2. **Do the revisions match?** When `drawing_revision_priced_to` differs from the `revision` on the intake form line, block. The estimate reflects another revision, and the job returns to `rfq-to-quote` step 7.

3. **What does `document_integrity.result` say?** A value of `foreign_geometry` blocks: the design step failed, and the model yields no hours. A value of `not_checked` degrades: hours may be derived after Gate 3, with a note on the internal sheet that the integrity check did not run.

4. **Does every feature have a `source_ref`?** Any feature lacking one is blocked individually, because a feature with no source is an inference.

5. **Is `model_checks` null?** Degrade, and say that the model was not checked against a hand calculation.

A check that never ran (`not_checked`, a null `model_checks`) degrades with a disclosure, whereas `foreign_geometry` and a revision mismatch block.